**Pre-send checklist: attaching a file to a Claude Messages API request in Python**

Run through these checks before calling `client.messages.create`.

- [ ] **The format suits the block.** A `document` block cannot carry .docx or .xlsx. Extract plain text from those and include it in the message itself.
- [ ] **Pictures in Word files survive.** A .docx file that contains images should become a PDF first, which brings built-in image parsing and allows citations from the PDF.
- [ ] **Pictures use their own block.** An uploaded JPEG, PNG, GIF or WebP (`image/jpeg`, `image/png`, `image/gif`, `image/webp`) belongs in `{"type": "image", "source": {"type": "file", "file_id": file_id}}`.
- [ ] **The ID came from the upload.** The Files API returns an `id`, and you pass it as `file_id`. Do not accept IDs from end users, because any API key with workspace access can read every file in that workspace.
- [ ] **The content list matches the route.** An uploaded PDF or plain text file is referenced, while inline text needs no ID.

```python
# Referenced upload
content = [
    {"type": "text", "text": "Please summarize this document for me."},
    {"type": "document", "source": {"type": "file", "file_id": file_id}},
]

# Alternative: inline text
with open("document.txt") as f:
    text_content = f.read()
content = [{
    "type": "text",
    "text": f"Here's the document content:\n\n{text_content}\n\nPlease summarize this document.",
}]

response = client.messages.create(
    model="claude-opus-5-6",
    max_tokens=1024,
    messages=[{"role": "user", "content": content}],
)
```

- [ ] **Output handling checks the block type.** `response.content` is a list of blocks, so print only the text ones:

```python
for block in response.content:
    if block.type == "text":
        print(block.text)
```